The lone salesperson at a commercial roofing firm has two free hours and sixty open leads. She normally dials from the top of the list alphabetically and improvises once someone answers.

The Claude Small Business plugin can decide the order. Its lead-triage skill scores leads on engagement, fit and urgency, then writes a call card with talking points for the top ones. The `/call-list` command runs lead-triage to pick the top leads to call today, with a call card for each. Both use Apollo, Clay, Gmail, Google Calendar and HubSpot by default, and customizing the plugin can point a skill at a different CRM.

With a Pro, Max, Ultra, Team or Enterprise plan and the plugin added in Claude on the web or desktop, she types `/` in the chat bar and picks `/call-list`. Asking "who should I call today?" also works, since Claude picks the skill that fits.